`GoogleCloudBackend` and `VertexBackend` in the Anthropic Java SDK illustrate a naming rule that holds in every Anthropic SDK. A client name containing `GoogleCloud` targets Claude Models on Google Cloud (Anthropic managed), and one containing `Vertex` targets Claude Models on Google Cloud (Google managed). The Go SDK follows the rule in all-lowercase form:

```text
googlecloud.NewClient()   Anthropic managed
vertex.WithGoogleAuth()   Google managed
```